After moving her team's agent to a new build server, Sofia, a platform administrator, sees runs failing and wants her wrapper script to say clearly when the machine's cloud login is the cause.

The TypeScript Agent SDK has a value for this in the `error` field of `SDKAssistantMessage`. `'cloud_credential_error'` means Claude Code couldn't obtain usable AWS, Google Cloud or Azure credentials on the machine it runs on, so that machine is where she should investigate.

```typescript
if (message.type === "assistant" && message.error === "cloud_credential_error") {
  console.error("No usable cloud credentials on the machine running Claude Code");
}
```

Versions matter here. The value requires TypeScript Agent SDK v0.3.267 or later, which bundles Claude Code v2.1.267. For Azure it requires Claude Code v2.1.317 or later; because the SDK version tracks the bundled Claude Code version, that means the SDK release with the same patch number or later.